**Q: Making every report carry a table of its figures feels heavy to me. Why doesn't Claude for Manufacturing simply instruct its skills to double-check their numbers?**

The plugin's `shared/computed-figures.md` file, in Anthropic's claude-plugins-official repository, gives the reason directly: a rule that says "check your numbers" is a rule nobody can see being skipped. So the file makes the check "an output, not an intention." That output is the figures block, a code-produced table with one row per reported figure, placed before the prose. With it, a reader can check three things without re-running anything: that the prose quotes the block, that a ratio comes from the same computation as its parts, and that subtotals reconcile to their total.